**Q: We have an old host rule in one of our Claude Tag Bundles that nobody needs anymore. If I remove it, what happens to the requests it used to handle? Do they all get blocked, or all get let through?**

There is no single outcome. The rule is a Bundle Domain, an entry in a Claude Tag Bundle that allows or blocks requests in the sessions that can use the Bundle. After you delete it, the requests that it allowed or blocked are decided by what else covers them. That holds for allow entries and block entries alike, so the result depends on what else applies to those requests.

Remove it with Delete Bundle Domain in the Claude Tag API:

```
DELETE /v1/organizations/claude_tag/bundles/{bundle_id}/domains/{domain_id}
```